**I put one extra tool in my `agent_with_overrides` object, expecting it to be added to the agent's existing tools. Why did the others disappear?**

Overrides replace lists and do not merge them. When you create a Managed Agents session with `POST /v1/sessions` in the beta Claude API, the `tools`, `skills` and `mcp_servers` fields of an `agent_with_overrides` object are full replacements: the array you send becomes the entire list. To keep existing tools alongside a new one, include them all. An empty array clears the list, and leaving the field out preserves the agent's own list.

This body clears MCP servers while keeping the agent's tools and skills:

```json
{
  "agent": {
    "type": "agent_with_overrides",
    "id": "YOUR_AGENT_ID",
    "mcp_servers": []
  },
  "environment_id": "YOUR_ENVIRONMENT_ID"
}
```